**A hookify rule file: `dangerous-rm.local.md`**

Hookify is a plugin in the GitHub repository anthropics/claude-plugins-official. It lets a user create hooks without editing `hooks.json` files. Each rule is instead a small markdown file that defines a pattern to watch for and a message to show when that pattern matches. One of the plugin's examples, `plugins/hookify/examples/dangerous-rm.local.md`, defines a rule called `block-dangerous-rm`, whose job is to stop dangerous `rm -rf` shell commands. The whole file reads:

```markdown
---
name: block-dangerous-rm
enabled: true
event: bash
pattern: rm\s+-rf
action: block
---

⚠️ **Dangerous rm command detected!**

This command could delete important files. Please:
- Verify the path is correct
- Consider using a safer approach
- Make sure you have backups
```

The file has two parts. The first, between the two `---` lines, is YAML frontmatter, a block of key-value settings at the top of a markdown document. It holds five fields: `name`, `enabled`, `event`, `pattern` and `action`, set to `block-dangerous-rm`, `true`, `bash`, `rm\s+-rf` and `block` respectively.

The second part is everything below the closing `---`. This markdown body is the message displayed when the pattern matches. It opens with the bold heading "Dangerous rm command detected!" and then states the risk, that the command could delete important files. Three requests follow as a bulleted list: check that the path is correct, think about a safer approach, and confirm that backups exist. The frontmatter decides when the rule fires and what it does, and the body supplies the words that are shown when it fires.